# Migration Plan: From a Polling Loop to Managed Agents Webhooks

A Python service on the Claude API checks its Claude Managed Agents sessions on a timer to see whether an agent is waiting for input. The plan replaces that loop with webhooks, which deliver a notification when a major state change happens.

**1. Confirm the platform.** Webhooks are listed for the Managed Agents API only, on the Claude API and on Claude Platform on AWS. The service qualifies today. A later move to Claude Platform on AWS would meet the same listed support there: Managed Agents, in beta, for all models.

**2. Record the beta dependency.** Beta headers give access to experimental features and new model capabilities before they join the standard API. Webhooks are such a feature and require `managed-agents-2026-04-01`.

**3. React to events.** An event carries a type and an ID rather than the full object, so the handler fetches the session. In this Python SDK fragment, `event` is the verified result of `client.beta.webhooks.unwrap()`, and `notify_user` is the application's own function:

```python
if event.data.type == "session.status_idled":
    session = client.beta.sessions.retrieve(event.data.id)
    notify_user(session)
return "", 204
```

**4. Keep cleanup as a separate job.** The `204` response acknowledges the delivery. Sessions are stateful resources, and a transcript stays in place until the developer deletes it. Removing transcripts remains the team's task after the migration, just as it was under polling.